**Routing customers who aren't on Enterprise Frontier Safeguards**

*Platform with EFS. Some customers have ZDR, some have nothing. Which workspace for each?*

Each group has its own destination on Claude Platform. A customer who gets zero data retention (ZDR) instead of Enterprise Frontier Safeguards (EFS) is served through your workspace for ZDR traffic. A customer with neither arrangement is served through the workspace without EFS. Don't send either group to the workspace with EFS on, which carries requests for EFS customers whose bucket you hold. Keep in mind that Anthropic can refuse a customer's requests in a workspace with EFS on until it has approved that customer's user profile for EFS.